Tomás, a technical writer who scripts his own tooling, built a helper agent with the Claude Agent SDK to check documentation for broken terminology. He listed only `Read` and `Grep` for it, later enabled `memory` on the same helper, and was surprised that it could now change files.

This is how the `tools` field of a subagent definition works. A subagent is a separate agent instance that the main agent spawns for a subtask. When the definition lists tools, the subagent gets those tools. The exception is `memory`: with `memory` enabled, the subagent also gets Read, Write, and Edit, even when the list does not name them.

Tomás has to count those three extra tools whenever `memory` is on. With `memory` not enabled, his list of `Read` and `Grep` is what the subagent receives.